# Briefing: keeping a Zoom RTMS stream alive and closing it down

An RTMS client for Zoom maintains a signaling WebSocket and a media WebSocket for each stream. The partner-built Zoom plugin's RTMS lifecycle guide, in anthropics/knowledge-work-plugins, covers three things such a client handles after streaming begins.

Heartbeats come first. A keep-alive request is `msg_type: 12`, and it can show up on either socket, so both message handlers need a case for it. The reply is `msg_type: 13` with the request's own `timestamp` copied back, sent on the socket that received the request. On the media side:

```javascript
case 12:
  mediaWs.send(JSON.stringify({
    msg_type: 13,
    timestamp: msg.timestamp
  }));
  break;
```

Session end is announced by webhook, under a name that depends on the product: `meeting.rtms_stopped`, `webinar.rtms_stopped` or `session.rtms_stopped`. The handler acknowledges with HTTP 200 first. After that it uses the payload's `rtms_stream_id` to close both connections and drop them from the maps that track them:

```javascript
const RTMS_STOP_EVENTS = ['meeting.rtms_stopped', 'webinar.rtms_stopped', 'session.rtms_stopped'];

app.post('/webhook', (req, res) => {
  res.status(200).send();
  const { event, payload } = req.body;
  if (RTMS_STOP_EVENTS.includes(event)) {
    const streamId = payload.rtms_stream_id;
    signalingConnections.get(streamId)?.close();
    mediaConnections.get(streamId)?.close();
    signalingConnections.delete(streamId);
    mediaConnections.delete(streamId);
  }
});
```

Webhooks are not the only signal the guide watches. It also registers a listener for the signaling socket's `close` event, which supplies a code and a reason:

```javascript
signalingWs.on('close', (code, reason) => {
  console.log('Signaling closed:', code, reason);
});
```

Any reconnection logic an application needs belongs in that listener.